**Cleaning up service account access and telemetry with Terraform**

The result of revoking a service account's workspace access with the Anthropic Terraform provider depends on the workspace. In a non-default workspace the account is removed. In the organization's default workspace it remains, holding the `workspace_user` role again. Both outcomes come from `terraform destroy` on `anthropic_workspace_service_account`. If the cleanup also involves deleting an OpenTelemetry destination, the resource to destroy is `anthropic_telemetry_destination`.